**Q: I assumed the dcf-model skill discounts Year 1 cash flow by a full year, Year 2 by two years, and so on. Is that how it works?**

No. The dcf-model skill (DCF Model Builder), part of the model-builder agent plugin in Anthropic's anthropics/financial-services GitHub repository, tells Claude to use the mid-year convention when building a discounted cash flow (DCF) valuation. Cash flows are assumed to occur in the middle of each year, so the discount periods run 0.5, 1.5, 2.5, 3.5, 4.5 and onward. Each period goes into the discount factor, where WACC is the weighted average cost of capital:

```
Discount Factor = 1 / (1 + WACC)^Period
```

Year 1 therefore uses a period of 0.5, and Year 2 uses 1.5.